Extending a custom conversation retention period won't bring back transcripts that already expired under it. If your organization sets a finite period, it replaces the 6-year default, including when it is the shorter of the two, so anything needed beyond that point has to be exported ahead of expiry. Organizations with HIPAA readiness enabled have a 30-day horizon. These rules govern the Compliance API's records of sessions that ran on users' machines, known as local session transcripts.